**A task that stays in Cowork with an error after a delete**

If an item remains in Cowork and shows an error after someone tried to remove it, the removal did not finish, and another attempt is possible. This holds for tasks and for Dispatch chats alike. For a Dispatch chat, deletion additionally clears older copies stored on the same machine. Both behaviors came to Claude Desktop on 2026-10-27 in version v4.29.0.